A bakery owner keeps her books in QuickBooks Online, while her brother, who runs a landscaping business, keeps his in Xero. Both of them already use Claude, and over dinner they wonder whether a single add-on could bring the bookkeeping for either accounting system into it.

NumbersGame is the plugin that fits both cases. It is listed in the Claude plugin marketplace at https://claude.com/marketplace/plugins/numbersgame, where its description opens with the words "QuickBooks Online and Xero bookkeeping inside Claude." The listing names those two accounting products and no others, so the baker's books and the landscaper's books are both within its stated scope. To check the fit, each of them can open that marketplace page and compare the listed tasks, such as month-end close and reconciliations, with the work they need done.